# Questions and Answers: When a Claude Code Session Will Not Start or Proceed

**My cloud session was refused. What does the error tell me?**
Claude Code 2.1.296 (October 9, 2026) improved these errors in two ways. They began explaining why the organization's policy couldn't be loaded, and they began naming an API key or auth token that overrides the claude.ai login.

**What if my claude.ai login was rejected or has expired?**
Sign in again. Version 2.1.299 (October 14, 2026) changed that error to give the command:

```bash
claude auth login
```

**I administer a self-hosted environment. How do I narrow down its sessions?**
Open the environment's Activity tab in admin settings. The 2.1.296 release added a status filter to both the Sessions list and the Runners list, and it accepts several statuses together.

**How do Claude apps gateway settings reach Claude Desktop's Code tab?**
Through the `code` key that 2.1.296 added to `managed.policies[]`. It holds the same settings as `cli` and also applies them in the Code tab. When it stands beside `desktop`, Claude Desktop's gateway mode is turned on. The same release made the reason for a failed start show as a reply in the Code tab, including on a machine not set up for the gateway's `code` settings.

**Requests fail with status 529. Can retries wait longer?**
Yes. A 529 marks an overloaded request. Version 2.1.296 added `CLAUDE_CODE_OVERLOADED_RETRY_MAX_DELAY_MS`, an environment variable that gives the retry backoff a longer maximum delay.